**One ticket, two meanings**

A ticket for a food-truck ordering assistant says only "add MCP". One teammate estimates a week of writing client code to reach the menu provider's MCP server, and another says that no client is needed.

They are describing different things. Model Context Protocol (MCP) is the open protocol that standardizes how applications provide context to large language models. The MCP connector is a feature of the Claude API that uses it: API users connect to MCP servers directly from the Messages API without building an MCP client. The connector supports features such as tool calling.

Since the assistant calls the Messages API, the second teammate's route is available. The rewritten ticket should name the MCP connector and note that the feature is in beta, so the team can plan with that status in mind.